"Why can't I just open my own channel?" asks Priya, a student who recently joined the MCP Discord and wants a group on a topic she cares about.

SEP-1302 (created 2025-08-05, Final), which formalized Working Groups and Interest Groups in Model Context Protocol governance, considered a free-for-all creation process and turned it down. Such a process would be very community-driven, but overlapping groups would quickly fragment conversation and collaboration to an untenable level, so the SEP held that a centralized point of discernment was needed. For a Working Group, the accepted route began with a template in the #wg-ig-group-creation Discord channel. A community moderator then reviewed it and called a vote, where a majority positive result over 72 hours approved creation, and core and lead maintainers could veto. Priya should bear in mind that the SEP is a historical record that omits later changes.